A museum's archive assistant digitizes 400 scanned letters. It told Claude that the batch was under way, got an empty response and left it out of `messages`. The first 50 letters are now ready, and the developer wants to paste them into the existing block.

That block should stay unchanged. With async tools on the Claude Messages API, the first `tool_result` with `status: "running"` marks a call as in progress, and output doesn't belong in it. A second block beside it isn't possible either, since a message holds only one result per call.

When the last `user` message has the first running result and the new result is also running, there are two options. The application can keep waiting and include the 50 letters in the call's final result. To deliver them sooner, it sends the request again, gets Claude's response, and then sends the output as a late result.